`(event_id, index)` is the key of the scratch buffer used to accumulate Claude Managed Agents live previews, the text streamed during generation. In plain Python over parsed JSON events, with `render` standing for the application's display code:

```python
if event["type"] == "event_start":
    buffer[event["event"]["id"]] = {}
elif event["type"] == "event_delta":
    entry = buffer[event["event_id"]]
    i = event["delta"]["index"]
    entry[i] = entry.get(i, "") + event["delta"]["content"]["text"]
    render(entry)
```

The start event creates an empty entry and each delta extends it. The result is provisional until the buffered `agent.message` replaces it.